"Claude for nonprofits in action: AI policy" is a Claude Academy tutorial that follows a development associate at a nonprofit who has thank-you letters to write. It shows her asking, "Can I put our donor list into Claude?" She raises the question before she connects any tools to Claude and before she shares the list, because she takes care with donor information.